**Q: I set `networking: limited` on my Claude Managed Agents environment. That locks web search down to my allowed hosts too, right?**

It doesn't. According to Anthropic's launch-your-agent skill, environment networking does not govern the web tools. Restricting an agent to specific sites or APIs involves two separate controls, and you usually want both.

For the web tools, set `allowed_domains` (or `blocked_domains`) on the `web_search` / `web_fetch` entries of the toolset's `configs`. That decides what those tools can reach.

For the sandbox itself, meaning bash, curl and SDKs, use environment `networking: limited` with `allowed_hosts`, plus `allow_mcp_servers` / `allow_package_managers`.

The skill files this restriction as hardening under Next directions, its plan for versions after the first launch.